**Q: PowerPoint reports my `pptxgenjs` deck as corrupt. It has a stacked column chart and a combo chart with a second axis. Where do I look?**

Check both charts, since Anthropic's `pptx` skill in anthropics/skills documents a corrupting mistake for each.

On a stacked bar or column chart, `dataLabelPosition` must be `ctr`, `inEnd` or `inBase`. The value `outEnd` corrupts the file.

A combo series that uses `secondaryValAxis`/`secondaryCatAxis` needs both `valAxes` and `catAxes` on the chart options, with two entries each. Supplying only `valAxes` is not enough. Without both, `pptxgenjs` writes axis ids that it never declares, and PowerPoint discards that chart and reports the file as corrupt.

The skill's validator reports both faults and names the fix:

```
python scripts/office/validate.py deck.pptx
```